**Q: Where does `/pre-meeting` look first for meeting notes, and what happens when Zocks has nothing on my client?**

The `/pre-meeting` skill in the Claude for Financial Advisors plugin sets an order. AI results and summaries from the meeting-intelligence tool (for example Zocks) come before the raw transcript, which Claude is to use only when the client's verbatim words are needed, as in a direct quote. If the tool isn't connected, or is connected but returns no contact or meetings for the household, Claude falls back to whatever the CRM has logged from prior meetings. The skill calls the empty result the common case, rather than a missing connector. A manual paste or upload comes last, only if neither is available.